`claude-fable-5` and `claude-mythos-5` are the Claude API model IDs for Claude Fable 5 and Claude Mythos 5, the older versions that come before the 5.1 and 5.2 releases. Neither ID has a minor-version suffix. Both models are still served, yet for new work the preferred choice over either of them is Claude Fable 5.2, `claude-fable-5-2`.